**Step 4 of tres-invoice-bill-matching: picking a match**

Step 4 of the `tres-invoice-bill-matching` skill, part of the TRES Finance plugin for Claude Code, is where the user chooses among ranked candidate matches between a blockchain transaction and an ERP invoice or bill. Claude is told to prompt: "Pick a number, or type `more` to widen the search (give me a contact name, date, or amount to focus on)." A number captures the chosen `(subTxId, invoiceOrBillId, entityType)`. Typing `more` re-queries with looser windows or the user's hints and shows a fresh list. An answer like "none of these" ends the step gracefully, with no match made.